# Code review: continuing a Claude conversation after a tool request

The snippet under review uses the Anthropic Python SDK with Claude Sonnet 5.5 (`claude-sonnet-5-5`) and adaptive thinking. `response` is the latest Messages API reply, `full_conversation` is the message history, and `weather` is the application's own tool function.

```python
block = next(b for b in response.content if b.type == "tool_use")
full_conversation.append({"role": "assistant", "content": [block]})
full_conversation.append({"role": "user", "content": str(weather(block.input["location"]))})
```

**The assistant turn is trimmed.** Only the tool request survives, while the thinking, redacted_thinking and text blocks are dropped. Thinking blocks carry a signature and are bound to the conversation prefix, so the assistant content must be sent back unmodified and in order.

**Only the first tool request is handled.** `next(...)` stops at one block. Every tool_use block in the turn should be executed and answered.

**The result isn't linked to its request.** A plain string does not say which call it answers. Each result should be a `tool_result` block whose `tool_use_id` is the `id` of the matching tool_use block, with the data serialized by `json.dumps`.

**Results belong in one message.** After iterating over several calls, collect the answers in a list and append a single user turn instead of one turn per tool.

The revision follows the loop body in the Claude Cookbook notebook "Extended thinking with tool use":

```python
import json

full_conversation.append({"role": "assistant", "content": response.content})
tool_results = []
for tool_use_block in (b for b in response.content if b.type == "tool_use"):
    tool_result = weather(tool_use_block.input["location"])
    tool_results.append(
        {
            "type": "tool_result",
            "tool_use_id": tool_use_block.id,
            "content": json.dumps(tool_result),
        }
    )
full_conversation.append({"role": "user", "content": tool_results})
```